Picture a parent who adds a school-lunch payment service's connector in Claude, gets an account through the prompt there, and a week later visits the service's website. The developer still has a cookie check in place that hides the Claude login option from anyone outside the test group, so the parent finds no button.

This is why one step comes before requesting Anthropic's review of sign-up from your connector, a Signing in with Claude feature that is in beta: show the Claude sign-in button on the login page to everyone. People who create their account through the **Continue with Claude** dialog box need that button to sign in again. The developer should remove the tester-only condition once the OAuth app is **Active** and open to any Claude user, and then submit the connector for review.